**UID 65532 and host-owned files in the manual MCP tunnel flow**

UID 65532 is the non-root user the proxy container runs as, and it is not the owner of files you generate with `openssl` on the host. In a manual Docker Compose deployment of MCP tunnels on Claude Platform (research preview), the server key reaches the proxy over the `./data` bind mount, and a host-owned file lacking world-read permission cannot be opened there. The install handles this with one command, `chmod 644 data/tls.key`.